**Q: I run Claude Code in `bypassPermissions` mode, so nothing should be blocked. Why can't it read a public artifact from a different company?**

Another organization's public artifact is a special case. Before Claude Code's Artifact tool reads such a page on claude.ai, it asks you first, and it does so even in auto mode. Where Claude Code has no way to ask, and `bypassPermissions` mode is one example, the tool can't read an artifact that you haven't approved in this conversation.

A second requirement could also be the cause. The Artifact tool can read other organizations' public artifacts only while feature-flag fetching is on, so check that it hasn't been turned off.